**What should my verifier do for each possible value of `user_profile_id`: a normal ID, empty, null, absent, or something odd like a number?**

`user_profile_id` is the optional field of leaf version `0x02` in the Access Transparency transparency log (beta), and there are three outcomes.

A string of any kind, the empty string included, goes into the leaf as exactly that string. If the Activity Feed omits the field or serves `null`, the leaf contains no `user_profile_id` key whatsoever, which is why an optional field is never `null` in a leaf. Any other JSON value, such as a number, boolean, array, or object, means you reject the served event.

Required fields behave differently: when omitted or `null`, they keep their key and enter as `null`.